**Q: I figured Claude could collect token counts and durations for all the skill-creator test runs at the end, in one go. Can't it look them up later?**

It can't. According to Anthropic's skill-creator skill (claude-plugins-official repository), each subagent run sends a notification on completion containing `total_tokens` and `duration_ms`, and that data isn't persisted elsewhere. The notification is the only opportunity to capture it. Claude is therefore told to save the values immediately to `timing.json` in the run directory, handling each notification as it arrives and not batching them. The file has three fields, as in this example:

```json
{
  "total_tokens": 84852,
  "duration_ms": 23332,
  "total_duration_seconds": 23.3
}
```